A watercolor painter has recorded a set of video lessons and wants to sell them straight to the people who follow her work. A friend mentions a company that appeared in one of Anthropic's customer stories, and she asks what it is and who runs it.

The company is Gumroad, an e-commerce platform where creators sell digital products directly to their audience, which is the kind of selling she has in mind. Anthropic's case study describes Gumroad as a remote-first, cooperative company. Its founder and CEO is Sahil Lavingia, who says in the case study: "Gumroad's remote-first culture and cooperative business approach make it special." Gumroad appears among Anthropic's customer stories because its staff, including customer support, use Claude to contribute to the product.